Suppose a harness on the Claude API summarizes old turns while keeping a verbatim tail of recent ones, or compacts in the background. On models with preserved thinking (Claude Fable 5.2, for example), the API checks every replayed thinking block against the history that preceded it, so rewritten history costs reasoning. These two compaction shapes can't naturally be expressed as pure appends unless the product can use on-demand compaction, which is offered for certain models and platforms under the `compact-2026-09-04` beta. Where it is unavailable, the team measures the loss and picks a mismatch setting.